A developer testing an MCP App through a connector added to Claude by URL may find that the embedded website is missing because the connector doesn't count as custom. The other possibility in the same case is that the view opened somewhere embedded sites aren't available for custom connectors. Claude reports either situation with the same text, in the `[mcp-ext-apps-host]` console line that names `frameDomains`:

```text
Not among the sites that Claude allows this connector to show
```